# Logging in the Anthropic Rust SDK

The `anthropic` crate, the public-beta Rust library for the Claude API, emits its logs through `tracing`. It stays silent until the program adds a `tracing` subscriber or a `log` logger. Events are divided among four targets, which are the names that a log filter selects.

The target `anthropic::http` describes traffic. Retries appear at `info`, and each request and response, with its headers, appears at `debug`. The values of request headers are redacted, except for a few safe ones.

Content goes to `anthropic::http::body` at the `trace` level: request bodies, and response bodies that are not streamed. Known secret fields of JSON are redacted there, but prompts and personal data are not. The filter `info,anthropic=trace,anthropic::http::body=off` logs everything else from the crate while leaving bodies out.

The plain `anthropic` target uses `warn` for deprecated models and thinking settings, for lists that end early, and for refusal fallbacks that fail or have no state. Invalid response fields that did not fail the call are logged at `info`, and a missing tracer provider at `debug`.

Finally, `anthropic::credentials` reports failures to refresh a token, credentials that hide other credentials, and unknown settings in profiles.

Redaction stops at these four targets. Other crates in the same program write their own logs, which can show credentials, most of all at `trace`. Where logs are shared, those crates should be left out. The filter `off,anthropic=debug` does this by turning everything off and then enabling the `anthropic` targets at `debug`.